A pricing rule written in-house, an API used only inside a company, and a proprietary dataset are all specific to one application. To let Claude use them through the Claude API, the developer writes a schema, runs the code whenever Claude requests it, and keeps the request-execute-report cycle (the agentic loop) going in the application. Tools built on this arrangement are called user-defined client tools, and both execution and the loop remain the developer's responsibility.